**Porting specialist agents from the OpenAI Agents SDK**

An OpenAI Agents SDK app that sends work to specialists with `handoffs=[...]` moves to the Claude Agent SDK for Python in two steps. First, rebuild every specialist as a subagent. Second, register those subagents under names on the orchestrator's options. For an expense app with one specialist that approves and another that escalates, the registration reads `agents={"approver": approver, "escalator": escalator}` inside `ClaudeAgentOptions(...)`. Note that the orchestrator gets results back rather than giving up the conversation. The objects `approver` and `escalator` are instances of the class imported here:

```python
from claude_agent_sdk import AgentDefinition
```